**Q: Images work in my Claude-powered Foundation Models session, so I figured the Files API must be wired in under the hood. How do I call it?**

You can't call it from there, and image support doesn't imply it. The Files API is unavailable through Claude for Foundation Models, the beta Swift package that brings Claude to Apple's Foundation Models framework, because Apple's provider protocol has no representation for it. Images take a different path. A model whose capabilities include image input declares the framework's vision capability, you pass image content through the standard session API, and the package converts it to the Claude API's image format. Apple's protocol can express image input, so that feature comes through, while the Files API stays outside the package.